# Self-check: predict what `claude plugin eval init` does

`claude plugin eval init` sets up an eval suite for a Claude Code plugin (v2.1.269 or later). It can lead to an authoring interview with Claude or to a blank case template. Predict each outcome, assuming the command runs in the plugin's root folder.

**1. A script with no terminal runs this:**

```bash
claude plugin eval init trailing-commas
```

It writes a blank single-case template for `trailing-commas`. The case name could not have been omitted, since it is required whenever there is no terminal.

**2. The same script adds `--interactive`.** The command fails. `-i, --interactive` insists on the interview and will not fall back to a template.

**3. A developer at a terminal runs this:**

```bash
claude plugin eval init tabs_v2.1 --bare
```

No interview starts. The command creates a blank `prompt.md` and `graders/criteria.md` for that case, and `--bare` also makes the name mandatory. The name is valid: it opens with a letter and contains only letters, digits, `.` and `_`. A `-` is the one other permitted character.

**4. The name is `_draft`.** It is invalid, because the first character must be a letter or digit.

**5. The name is `con` or `draft.`, on a machine that isn't running Windows.** Both are refused. The command rejects names Windows can't store on every platform.

**6. You ask Claude, during a Claude Code session, to run the command.** No template is written. The command prints the interview instructions, and that session follows them.